An online shop's support agent has a function called `Issue_Credit`, but Claude's search for `refund` comes back without it. The developer blames the capital letters and prepares to rename everything in lowercase.

Casing isn't the cause. The regex variant of the Claude API's tool search tool, `tool_search_tool_regex_20251119`, has Claude write Python `re.search()` patterns, and matching is case-insensitive. A deferred tool is missed when the pattern matches none of four fields: the tool's name, description, argument names and argument descriptions.

The developer should read all four fields, then test the pattern in Python:

```python
import re; re.search(r"refund", "Issue_Credit", re.IGNORECASE)
```

The pattern that Claude used is in the `pattern` field of the `server_tool_use` block's `input`. Here the name doesn't contain "refund", so the remaining three fields need the same test. Adding that common keyword to the description improves discoverability.